A wedding-speech drafting site gets its reply from Claude, but the C# developer cannot find the words in it. Each item in the response's content list appears to be a container and not the paragraph he expected.

In the Anthropic C# SDK, each item is a `ContentBlock`, a union wrapper: one type that holds any of several kinds of block. Its `.Value` property unwraps the variant object inside, and LINQ's `OfType<T>` keeps only the wanted kind:

```csharp
foreach (var text in response.Content.Select(b => b.Value).OfType<TextBlock>())
{
    Console.WriteLine(text.Text);
}
```

Here `response` is the result of `client.Messages.Create`, and the speech itself is in `text.Text`. If the site later wants Claude's reasoning blocks, the same chain works with one change: `.Select(b => b.Value).OfType<ThinkingBlock>()`.